Deciding how much state a Model Context Protocol (MCP) exchange should involve follows a fixed order of preference. A stateless design is the first choice, passing references to state is the second, and true statefulness is held back as the last resort. This ranking of three design principles comes from SEP-2575, "Make MCP Stateless", a proposal created on 2025-06-18 and preserved in Final status as a record of the accepted design.